Whoever runs a tool's code determines whether the application has to send the output back to Claude. Take an agent on the Claude API that edits a file with `text_editor` and reads a page with `web_fetch`. The edit happens in the application, so the application reports it. The fetch runs at Anthropic, as do `web_search`, `code_execution` and `tool_search`, so the application writes no report for it. Output from `text_editor`, `bash`, `memory`, `computer`, `browser` and user-defined tools travels back in a `tool_result` block that the application constructs.